# The Three Tiers of docket-watcher Compared

Court filings are public records, yet the `docket-watcher` Managed Agent template in Anthropic's anthropics/claude-for-legal repository handles them as untrusted input. The filer controls the text of a filing and can embed prompts, URLs and instructions aimed at the agent. The template responds with three-tier isolation, which divides the work so that only one tier reads filings.

| Tier | Touches filings? | Tools | Connectors |
|---|---|---|---|
| `docket-reader` | Yes | `Read`, `Grep` only | trellis, courtlistener (read-only) |
| `deadline-mapper` / Orchestrator | No, sees structured JSON only | `Read`, `Grep`, `Glob`, `Agent` | gdrive (jurisdiction config, read-only) |
| `tracker-writer` (Write-holder) | No | `Read`, `Write`, `Edit` | None |

`docket-reader` is the single tier exposed to filing text. Its two tools and its connectors are limited to reading, and what it returns is JSON that is length-capped and schema-validated.

The middle tier works from that structured JSON and not from filings. It is listed with a read-only gdrive connector for jurisdiction config, while `deadline-mapper` itself has no MCP and no web access and applies the rules that the deploying team has configured.

`tracker-writer` is the Write-holder, meaning it is the tier with the `Write` and `Edit` tools. It has no connectors and never sees raw filings. Its outputs are `./out/docket-report-<date>.md` and `./out/deadlines.yaml`.

The tier that reads filer-controlled text therefore lacks `Write` and `Edit`, and the tier that has them is never shown that text.